How much `anthropic-thinking-prefix-mismatch` tells you depends on the origin of the thinking block. This Claude API response header diagnoses a preserved-thinking mismatch, where a replayed block no longer matches the conversation before it. For a block that your own organization created, the header gives the kind of edit, its pattern and the changed path. For any other block it states the bare fact of the mismatch and nothing else. The header is unpublished and may change or stop without notice.